**Detecting a refusal in a TypeScript Agent SDK query**

When a stream ends with a refusal from the model, the turn is either retried on a fallback model or not retried, for instance when no fallback model is configured. A `type: "system"` message reports each outcome. The retried case has subtype `"model_refusal_fallback"`, names both `original_model` and `fallback_model`, and is typed `SDKModelRefusalFallbackMessage` (Agent SDK v0.3.170 or later). The case without a retry has subtype `"model_refusal_no_fallback"`, names `original_model`, and is typed `SDKModelRefusalNoFallbackMessage` (v0.3.193 or later).

```typescript
if (message.type === "system" && message.subtype === "model_refusal_no_fallback") {
  console.log("refused, not retried:", message.original_model);
}
```